**`BetaSelfHostedWork`**

`BetaSelfHostedWork` is the object returned by the Claude API's beta Poll for Work endpoint, `GET /v1/environments/{environment_id}/work/poll`. It is a work resource that represents one unit of work in a self-hosted environment. The environment worker polls for such work and executes it in a self-hosted sandbox. A pre-built version of that worker is provided in the SDKs and CLI and calls the endpoint automatically, so developers do not have to request these objects directly.